A developer whose Zoom App misbehaves needs a fast way from symptom to fix, whether the symptom is a blank panel, an error code or a failure after deployment. A diagnostic table, an error-code list, a step-by-step workflow and code for runtime checks cover that need in one file, `troubleshooting/common-issues.md`. That file is the "Common Issues" page of the `zoom-apps-sdk` skill, part of the Zoom plugin that Anthropic's `anthropics/knowledge-work-plugins` repository hosts under `partner-built/zoom-plugin`.